Dispatchers at a courier firm need route changes in seconds. Their Claude agent sometimes asks a second model for guidance, and those consultations come back as long essays when two sentences would do. Each one slows the dispatcher down and adds output tokens to the bill.

The consultation happens through the advisor tool on the Claude API, where the advisor model is the one that gives the guidance. On June 2, 2026, the tool gained a `max_tokens` parameter that caps the advisor model's output for each call. It reduces latency and output token cost for workloads that don't need full-length advisor responses.

Placement matters: the parameter is `tools[].max_tokens`, set on the advisor tool's definition inside the request's `tools` array. The cap applies per call, so every consultation during a route change is held to the value that the developer chooses.